**Amendment 8: an exceptions row**

Amendment 8 of the run1-toml difference report, in Anthropic's code-migration-kit-with-claude-code repository, proposed adding an exceptions row to rulebook section S2 for encoder-side errors in the toml 0.10.2 port:

```
ValueError → Error
TypeError  → TypeError
```

Messages would have to be byte-identical to Python's, because the report counted error messages as part of the parity surface, the observable behavior compared against the original. Translation A, the port that followed the rulebook, had improvised this mapping twice for lack of a written rule.